A team that wants to know which terms govern Anthropic's bucket-based safeguards offering should look at its own agreement with Anthropic, for example the Commercial Terms of Service, the Service Specific Terms, or the Internal use only terms. The offering made available under that agreement is Enterprise Frontier Safeguards (EFS). Its release status is beta.